Halfway through debugging a pet-grooming appointment agent, a developer wants coding help and starts to type the command for Claude Code in the window she has been using all morning. That window is the wrong place. She exported `ANTHROPIC_BASE_URL` and `ANTHROPIC_API_KEY` there to aim at her self-hosted Claude Managed Agents server, and Claude Code reads those same two variables. So does `docker compose`. Neither belongs in a shell configured this way.

The arrangement that works is one terminal reserved for the server and another for everything else. In the reserved one, each `ant` CLI command goes to her server, for example:

```bash
ant beta:agents list
```

Claude Code, and any `docker compose` commands, run in a separate terminal where she hasn't set those variables to the server's values.